Following a modernization as it happens, from the terminal, means seeing the estate map, the deck of rules under review, the sign-off dialog and a glance at the proof. Release 1.0.0 of Anthropic's code-modernization plugin for Claude Code put these four views together in one terminal feature. Its changelog calls it a live progress pane and labels it early access.